For non-coders, the change was a move from AI explaining how to do a task to AI carrying it out. Previous tools stopped at drafting a plan or suggesting a spreadsheet formula, while performing the actual work was something only Claude made possible. That is how Signy Roland, AVP of AI Transformation at League, described it to Anthropic. Her clearest example was League's finance team, where over 60 automated processes now cover formerly manual month-end, quarter-end and payroll work.